`reason` accompanies the states `nothing_to_copy` and `unknown` in `history-import-status.json`, the file in which Claude Desktop 4.16336.0 and later track migration to Claude Enterprise from Claude (third-party), the app on a cloud provider. Its values are:

* `no_third_party_profile`: the user account has no Claude (third-party) chats or sessions folder.
* `third_party_profile_removed`: that folder was removed after the migration began.
* `third_party_profile_not_recognized`: Claude can't confirm that the folder belongs to Claude (third-party).
* `no_third_party_sessions`: the folder holds no chats or sessions that Claude offers to migrate.
* `import_record_unreadable`: the reason for `unknown`.